Which circuit's or jurisdiction's test governs an infringement triage by default, and what routing suggestion should end it? Both answers come from the user's practice profile. The default test follows the entry recording where the practice is registered and where it enforces. The closing suggestion has to be consistent with the stated enforcement posture (aggressive, measured or conservative) and with whoever the profile names as approver for that kind of letter. Claude follows these rules under the `infringement-triage` skill of the claude-for-legal ip-legal plugin from Anthropic.